**Q: If I trust my git repo once in Claude Code, does that cover subfolders, other branches, submodules and worktrees?**

Three of the four. Inside a git repository, Claude Code keys workspace trust (your acceptance of the trust dialog) on the repository root.

* **Subfolders:** covered. The trust applies when you run `claude` anywhere in the repository.
* **Branches:** covered. A repository stays trusted when you switch branches.
* **Worktrees:** covered for a worktree of a standard clone, where Claude Code uses the main checkout's root.
* **Submodules:** not covered. A git repository nested inside the trusted one, such as a submodule, falls outside that trust.